**Q: Already ran a free scan and got a score. What does WebMCP Evaluator add, and what do I do with its output?**

According to its Claude marketplace listing, WebMCP Evaluator gives you "the build list beyond a free scan score." The plugin reviews one public HTTPS page and produces a build plan for making it ready for AI agents, including recommended tools, which are the tools it suggests adding to the page.

The listing describes two follow-up requests that you can make to Claude once you have the plan. One is to ask Claude to summarize the plan for the site owner. The other is to ask Claude to turn the recommended tools into WebMCP registration code.